**Starting fresh with MCP tunnels: is `/v1/organizations/tunnels/.../certificates` still the right route?**

A colleague's old script posts CA certs to the organizations path. I'm writing a new integration and was going to copy it.

**Answer:** Don't copy it. The Admin API endpoint `POST /v1/organizations/tunnels/{tunnel_id}/certificates` is deprecated and has been superseded by `/v1/tunnels` on the Claude API. A new integration needs three things:

- the `/v1/tunnels` path
- the beta header `anthropic-beta: mcp-tunnels-2026-06-22`
- a WIF token that carries the `workspace:manage_tunnels` scope

Both the header value and the scope differ from the ones the deprecated endpoint uses, which are `mcp-tunnels-2026-05-19` and `org:manage_tunnels`. The old endpoint is due for removal after a migration window, so code written against it now would have to be migrated.